A Lexile range of 600–850 marks the short informational text that can supply background for an upper-elementary social studies lesson; a mini-lecture led by the teacher is the other option. Before students read their primary sources, they work with 5–6 vocabulary words. Those sources should be accessible and somewhat scaffolded, for instance with sentence-level glosses on difficult words, and short documents and photographs suit the level well. Students write out answers to the analysis questions. This is the grades 3–5 guidance in `k12-lesson-plan-creation`, a skill in Anthropic's anthropics/k12-teacher-skills repository.